Four conditions cause Anthropic's example Python validator for the Claude API bash tool to turn a command down. The command can't be parsed; it is empty; its first token is outside `ls`, `cat`, `echo`, `pwd`, `grep`, `find`, `wc`, `head` and `tail`; or a later token is one of `&&`, `||`, `|`, `;`, `&`, `>`, `<`, `>>`, or starts with `$` or a backtick. The tokens behind these tests come from `tokens = shlex.split(command)`, which raises `ValueError` on unparseable input. Only operators written as separate words are caught.